# How to Get from Installation to a First Report with Windsor.ai for Organic Traffic

These steps cover the Windsor.ai for Organic Traffic plugin, a Claude marketplace listing whose purpose is reporting on organic search and website traffic from Claude through Windsor.ai.

1. **Install the plugin.** Open its page in the Claude marketplace and select "Add to Claude". The link opens in a new tab.

2. **Know where it connects.** Among the plugin's contents is the Windsor Organic Traffic connector, whose destination is mcp.windsor.ai.

3. **Sign in and connect data sources.** The `organic-traffic-get-started` skill exists for this stage and is meant to carry a user from setup to a first answer. It covers signing in to the Windsor.ai organic traffic MCP (Model Context Protocol) server. It also covers connecting sources such as Google Search Console, Google Analytics 4 (GA4) and Google Business Profile, and reconnecting them.

4. **Run an organic search report.** With Google Search Console connected, use this command:

```
/seo-report
```

The report draws on Google Search Console. It lists top queries and top pages, movers, and branded share, and it picks out pages that combine high impressions with a low click-through rate (CTR).

5. **Investigate a decline if one shows up.** A second command is built for falling traffic:

```
/find-traffic-drop
```

It identifies which pages, which queries or which channel lie behind a drop in organic clicks or sessions.